`client.beta.organization.spend_limits.increase_requests.deny` is how the Python SDK declines a pending spend limit increase request, a member's ask for a higher cap. It maps to `POST /v1/organizations/spend_limit_increase_requests/{id}/deny` in the Spend Limits API, which only Claude Enterprise organizations can use. The Enterprise Admin API key needs `write:spend_limits`. Anthropic emails the member about a denial by default, and `suppress_notification=True` turns that email off.

```python
import anthropic

client = anthropic.Anthropic()

increase_request = client.beta.organization.spend_limits.increase_requests.deny(
    "slir_01AbCdEfGhIjKlMnOpQrSt", suppress_notification=True
)
print(increase_request.id, increase_request.status)
```